Calling the API over raw HTTP, the developer of an antique-appraisal chat searches the token-count block of each response for an explanation of missed cache reads and finds only numbers.

The explanation sits one level up. When a Claude API request includes `diagnostics.previous_message_id`, cache diagnostics adds its finding under a top-level `diagnostics` key, next to `id`, `content` and `usage`:

```json
{
  "id": "msg_01Xyz...",
  "type": "message",
  "role": "assistant",
  "content": [{ "type": "text", "text": "..." }],
  "usage": {
    "input_tokens": 42,
    "cache_read_input_tokens": 0,
    "cache_creation_input_tokens": 41850,
    "output_tokens": 210
  },
  "diagnostics": {
    "cache_miss_reason": {
      "type": "system_changed",
      "cache_missed_input_tokens": 41850
    }
  }
}
```

In this example `usage` shows that nothing was read from cache, and `diagnostics` shows that the system prompt changed. The `cache_missed_input_tokens` value is an estimate, not a billing number. The parser must also accept `null` for `diagnostics` or `cache_miss_reason`. In streaming responses, the field arrives on the `message_start` event.